**Does the fallback model start over after a streamed refusal?**

*My understanding was that a retry always regenerates the answer from scratch. Is that true for Claude's client-side refusal fallback when some text has already streamed?*

Not always. The client-side refusal fallback middleware (beta) in the Claude SDKs retries refused Create a Message calls on the models in your fallback list. On a streaming request, when the refusal allows it, the middleware has the fallback model continue the partial output that the first model produced. The Claude API may reject that form of request. If it does, the middleware sends the retry once more without the continuation. In both cases the fallback model's events are added to the stream that is already open.